When a portfolio holds an asset in a jurisdiction whose maintenance rules are not built in, the foreign associate is asked to confirm its status, so that no date is calculated from rules the tracker doesn't understand. The maintenance mechanic gets recorded in the register's `custom_rules` block, and the deadline report shows the asset as `agent_managed`. This is how the portfolio skill in the ip-legal plugin of Anthropic's claude-for-legal repository deals with uncovered jurisdictions.